**Our dashboard switches on event types. Which new ones arrive with async tools?**

*We map every Claude Managed Agents event type and stop reason to a badge. I want to ship the extra badges before we turn on async tools.*

There are no extra badges to ship. Async tools in Claude Managed Agents (beta, header `managed-agents-2026-04-01`), where the agent makes tool calls from scripts, bring no additional thread status, stop reason, or event type. Your existing mapping still covers every value.

What you should retest is timing, because a thread changes status at different points than it does without async tools. Check the session badge too: a session goes idle only when none of its threads is `running`. If one thread has gone idle while another still runs, the session isn't idle yet.